**Q: I assume I have to install the Claude Code CLI through npm before any Claude Agent SDK cookbook notebook will run. Correct?**

Not in every case. The first setup step for the Claude Agent SDK recipes in Anthropic's claude-cookbooks repository is to install uv, Node and the Claude Code CLI, if you haven't already. The commands for uv and the CLI are:

```bash
curl -LsSf https://astral.sh/uv/install.sh | sh
npm install -g @anthropic-ai/claude-code
```

The `npm` step is optional, because the `claude-agent-sdk` package bundles the CLI. The exception is a notebook that lists the separate CLI install in its own prerequisites; for that notebook, run the `npm` command. Node is downloaded from nodejs.org.